**Questions and answers about search results on Claude Platform**

*Do I need a custom tool to get citations to my own documents?*
Not with the Messages API. A `search_result` content block, which wraps your text with a `source` and a `title`, can sit directly in a user message as top-level content. Returning the same block from a tool call is the other route.

*Does that hold for Managed Agents too?*
No. Managed Agents takes `search_result` blocks in tool results only. Each block there needs `citations.enabled` set to `true`, and `agent.message` events don't include citations.

*When is the top-level route a good fit?*
It suits content you already hold before the request: passages pre-fetched from your own search infrastructure, results cached from earlier queries, and content from an external search service. It is also handy during testing and development.

*Does the route change whether I get citations?*
It doesn't. On a supported model such as `claude-opus-5-6`, a Messages API answer that uses information from a search result includes citations automatically, with no special prompting, as long as citations are enabled. They are off by default, and all search results in one request must share the setting. A prompt that asks for only JSON might yield few or none.

*What tells me which document was cited?*
The citation repeats the `source` and `title` from the original search result. `source` is a string, while `title` is a string or null.

*Does the quoted passage use up output tokens?*
The passage arrives in the citation's `cited_text` field, and that field isn't counted toward output tokens.